**Is Claude Fable 5.2 really saying nothing between tool calls? I filter Messages API responses down to `text` blocks, and the transcript jumps from one call straight to the next.**

The filter is the likely cause. Claude Fable 5.2 (`claude-fable-5-2`) supports progress updates, which are short notes written between tool calls. Each one is returned as a thinking block of its own, and that block is empty unless you ask for its text. An app that shows nothing but text blocks therefore appears silent.

To get text into those blocks, change the display setting and send the beta, since the setting is still in beta:

```python
thinking={"type": "adaptive", "display": "updates"},
betas=["thinking-display-updates-2026-08-18"],
```

After that, widen your filter so that thinking blocks containing text are shown too.